**Q: A teammate made a plugin for herself, and I wanted to set its Default access in our Claude org. Why isn't there an option?**

An item that a member created for themselves has no availability setting. Availability, labeled **Default access** in a plugin's row menu, controls whether members see, install, or must keep a plugin. In **Organization settings** for a Claude Team or Enterprise organization, you can set it for two kinds of plugins:

* Plugins your organization owns
* Plugins from Anthropic's catalogs

For your teammate's item, the item's page shows different information: who created it, who they've shared it with, and any request to publish it.